# Worked Example: Planning a Dinner with Claude on iOS

Mara has a Pro plan and wants to arrange dinner with a friend using the Claude iOS app. One conversation covers the time, the place and the invitation.

**Finding a time.** She asks, "Which evenings am I free this week?" Claude needs calendar access and requests it, since she hasn't granted it yet. It then reads her calendar, identifies the open slots, and Mara picks Thursday.

**Finding a place.** Next she types, "What's nearby for dinner?" Claude asks for access to her location, and after she allows it, suggests restaurants based on where she is. This step depends on her plan: a member of a Team or Enterprise plan can't access the location tool at this time.

**Seeing it on a map.** The suggested restaurants appear on an interactive map. Mara taps a couple of them to see more details. Selecting one opens it in Apple Maps, which handles navigation with turn-by-turn directions.

**Booking the slot.** She asks Claude to add dinner on Thursday at 7 PM. Claude prepares the event details and adds the event to her calendar. If plans change, whether Claude can edit an event depends on her ownership of it.

**Inviting her friend.** Finally she asks for a short invitation. Claude shows a preview of the message, and tapping the card opens it pre-filled. Her friend uses WhatsApp, one of the supported third-party messaging apps along with Slack, Messenger and Signal. Had she preferred email, the draft could have opened in Mail, Gmail or Outlook with the subject and content in place. Mara adjusts one sentence and sends it herself.